**Execution order under `run_tools_eagerly=True`**

`run_tools_eagerly=True`, used with `stream=True` on `client.beta.messages.tool_runner()` in the Anthropic Python SDK, runs tools while the reply is still streaming. It does not run them in parallel. The calls execute one at a time, in the order the model has moved on from them, and reading the stream waits for as long as a call is running.